**Checking verified-domain usage from claude.ai**

Before enabling single sign-on (SSO), an organization may want to see how its verified domains are being used across Claude organizations. From Claude itself (claude.ai, as opposed to Claude Console), that information sits in the admin settings. The address claude.ai/admin-settings/organization leads to the Organization and access section, which contains a Domains section. Clicking "Domain memberships" there brings up the details.